# How to control dynamic workflows on a `multiagent_20261001` agent

In Claude Managed Agents (beta, header `managed-agents-2026-04-01`), dynamic workflows let an agent start a workflow run, which handles work with many pieces, such as hundreds of documents, better than a roster of subagents does. The `workflows` setting governs the feature on agents whose `multiagent` field uses the `multiagent_20261001` type.

**1. Assume workflows are on unless you disabled them.** Each of these actions leaves the feature enabled:

- creating the agent on this type without `workflows`, or with `workflows: null`
- switching an existing agent to this type without `workflows`, or with `workflows: null`
- sending an update that contains `workflows: null`

**2. Decide whether the agent should have them.** Simple agents should run with workflows off. The same applies when the user has said not to use workflows or has asked to keep the agent's cost down. Because the default is on, skipping the setting at creation does not achieve this.

**3. Turn them off with an explicit value.**

```
workflows: {"type": "disabled"}
```

**4. Keep them off in later updates.** An update that omits `workflows` preserves the disabled state. An update that sends `workflows: null` is a different request, and it switches the feature back on. If your code builds update payloads by filling unused fields with null, drop this key from the payload or send the disabled value again.

**5. State the setting even when the default suits you.** For an agent that should have workflows, the recommended practice is still to write `workflows` out in the config and not to depend on the default.